Before switching an internal coding agent to Claude Fable 5.2, a payments startup's platform lead wants a checklist for reviewing pilot transcripts. The model behaves differently from earlier ones in several ways, and its prompting guide addresses these known patterns:

* A turn ends before the work is done.
* A coding agent copies existing code, or reports problems and leaves them.
* Long agentic turns look silent.
* A session starts more subagents than the task needs.
* Agents ask for approvals they don't need, or hold routine work.

Safeguard refusals can be counted in code, because those requests return:

```text
stop_reason: "refusal"
```

Begin with whichever pattern the transcripts show. Early stopping, for example, calls for system prompt text about finishing the whole task. Apply system prompt or tool description changes in new conversations only, because a resumed conversation can fail the prefix check and get a 400 error.